**Worked example: testing a night-shift cluster**

Fourteen parts have failed, and eleven came from night shift. The root-cause-capa skill in Anthropic's Claude for Manufacturing plugin uses these numbers to show why a cluster needs its base rate, meaning the group's share of all parts run.

The comparison is calculated in code, as the skill requires for every pattern check, and then stated in plain language. A quality manager with their own control chart will test an eyeballed claim, and a claim with no arithmetic behind it loses their trust fast. Eleven of fourteen is about 79 percent. If night shift ran eighty percent of the parts, the cluster means nothing. The skill calls this the most common way a clustering claim turns out to be nothing. Small counts get the same plain treatment: three failures split two-to-one across shifts is not a pattern.

Had the shift cluster held up, it would point at training, staffing, a handover or an overnight environmental swing. The skill reads the other groupings as follows.

| Grouping | Points at |
|---|---|
| Material lot | The supplier (the signal that routes into Chain 5) |
| Operator | Training or a work-instruction gap |
| Machine or cell | Equipment condition, tooling or a setup |
| Position relative to a tool change | Tool wear, which usually also shows as a trend rather than a cluster |

Suppose the failures grouped by operator. The skill says to name the pattern and not the person's competence. "The operator misread the print" is a symptom. "Two revisions of the print were in circulation and the shop copy was not controlled" is a root cause. In the skill's view, an investigation that ends on a named individual has almost always stopped one question early.